**Why does a legal tech vendor like Legora care so much about a model being flexible?**

Because legal needs vary widely. Anthropic's customer story on Legora says that in legal tech every practice area and every jurisdiction has different requirements. Legora CEO Max Junestrand connected Claude to that problem directly: "Claude gives us the flexibility to build more diverse solutions faster." The story presents this as a benefit that reaches beyond productivity gains for individual lawyers. Legora, a European company that builds AI tools for law firms and in-house legal teams, uses Claude throughout its platform.